**Finding the rules before starting**

Before her small security consultancy spends a week examining Anthropic's teacher-focused code, Adaeze wants to read the company's written rules for outside researchers who hunt for flaws. She needs to know where those rules are kept.

The code is in anthropics/k12-teacher-skills, the GitHub repository containing the source code and evaluation framework for the agent skills included with Claude for Teachers. According to its security policy (SECURITY.md), under the heading "Anthropic Bug Bounty", Anthropic's Bug Bounty Program Guidelines are defined on its HackerOne program page:

```
https://hackerone.com/anthropic
```

HackerOne is where Anthropic's security program is managed, and SECURITY.md points to that page for the guidelines. Adaeze sends the link to her team to read first. The program page is a different address from the HackerOne submission form, which the policy gives for reporting validated vulnerabilities.